**Q: I came across something called AirOps while browsing the Claude Marketplace. What kind of product is it?**

The Claude Marketplace lists the AirOps AI Marketing Platform under the label "AI Search Platform | Powered by Claude." So it is a product from AirOps that runs on Claude, and its category is AI search. The intended audience is marketing leaders: AirOps describes the product as a platform plus agents, backed by AirOps' own team of experts, for analyzing brand performance and executing strategy across key channels. It can be bought through the Claude Marketplace as well.